After three years at her company, Hana belongs to so many Slack channels that her sidebar is unusable. She asks the assistant to look at her sidebar and sort it out for her.

Claude Tag, Claude working in a Slack workspace, can't see it. Slack doesn't expose personal account settings to apps, and that covers the sidebar, notification preferences, channel membership, and DMs between a person and other people.

Claude can still help with the planning. Hana pastes her channel list, or attaches a screenshot of it, and asks for a scheme:

```text
@Claude here is my channel list. Propose a way to group these by project and priority.
```

Claude proposes an arrangement, and Hana applies it herself in Slack.